Blank fields stare back from a low-code automation tool: base address, path, headers. An operations developer at a wedding-venue marketplace holds a key for pulling the company's Claude event history and has to fill them in.

For the Compliance API, an organization that holds a Compliance Access Key or an Admin API key sends requests to `https://api.anthropic.com`, with every endpoint under `/v1/compliance/*`. Two headers go on each request: the key in `x-api-key` and a version in `anthropic-version`. In cURL form:

```bash
curl --fail-with-body -sS \
  "https://api.anthropic.com/v1/compliance/activities?limit=1" \
  -H "x-api-key: $ANTHROPIC_COMPLIANCE_ACCESS_KEY" \
  -H "anthropic-version: 2026-10-21"
```

Saving both as default headers is wise, because a request without `anthropic-version` gets a 400 `invalid_request_error` on some endpoints and is processed as version `2023-06-01` on others. Organizations on Claude Platform on AWS or Claude Models on Google Cloud (Anthropic managed) use their platform's credentials and base URL instead.